Karim, an admin at an accounting firm, switched on Skills for his Claude Enterprise organization. The next day an auditor messages him that the packaged workflow she was promised still can't be used.

The likely gap is a second setting. A skill is a folder of instructions, scripts, and resources that Claude loads for a task, and skills require code execution. Before members can use any skill, two things must be on in Organization settings: Skills, and the "Cloud code execution and file creation" setting. Some consoles still show the second one as "Code execution and file creation", so Karim should look for either label. Until both are turned on, no member of the organization can use a skill at all.